**The extraction script in the Base Action's review example**

The extraction script in the Claude Code Base Action README pulls Claude's output from `executionLog`, the parsed JSON array of events in the action's execution file. It walks backwards from the end and takes the last `result` event whose `result` is a string. When no result event was written, a second backward loop falls back to the last assistant message that contains text and joins that message's text blocks with newlines. The preferred pass is:

```js
let review = '';

// Prefer the final result event when it is available.
for (let i = executionLog.length - 1; i >= 0; i--) {
  const entry = executionLog[i];
  if (entry?.type === 'result' && typeof entry.result === 'string') {
    review = entry.result;
    break;
  }
}
```